Four default columns, "To Do", "In Progress", "In Review" and "Done", are laid out side by side, each a fixed 300px wide and separated by 16px gaps, inside a container that scrolls horizontally. Every board can configure its own columns rather than keeping those defaults. These measurements and names belong to the Kanban board specified for Canopy, a JIRA-like project management app, in `prompts/canopy/BUILD_PLAN.md` of Anthropic's archived repository anthropics/riv2025-long-horizon-coding-agent-demo.